# Triage questions for a transparency log monitor

These answers help separate expected behavior from real anomalies in the Access Transparency transparency log, which is in beta for eligible customers and read through the Compliance API. The field `transparency_log_leaf_index` on an Activity Feed event gives that event's position in the log, and a checkpoint is the log's signed commitment to its entries.

**An Access Transparency event has no index. Is that a problem?**
Compare its date with two facts. If your organization was not enrolled at the time, either because enrollment had not begun or because it fell between an un-enrollment and a re-enrollment, the gap is normal. It is also normal if the event predates the creation of your log, as older history does for organizations enrolled before the log was introduced. An index-less event from an enrolled period after the log's creation is not expected.

**Could a fault explain a missing index?**
With the log in existence and enrollment active, a fault that blocks the feed from obtaining the index delays the event. Events are appended before the feed serves them, so the delayed event already sits in the log. It shows up, with its index, after remediation.

**The index is present. Is the event verified?**
No. Verify inclusion before counting it as committed. Escalate if the inclusion proof still cannot be fetched long after a covering checkpoint should have been published.

**The log cannot prove it extends a checkpoint it once signed for us. Is our request wrong?**
Classify this as a verification failure and not as a usage error.